Researchers using a literature-review app select any number of papers for Claude to compare. The developer guesses at size by counting characters, and learns that a batch was too big only after the Claude API rejects it.

The token counting API replaces that guess. It estimates token usage before messages are sent to Claude, which helps keep requests within the context window, the limit on text a model can reference including its response. The app can get the estimate for the selected papers, compare it with the chosen model's window, and ask the user to remove some if needed. Room for the answer matters too. Oversized input alone returns a 400 `invalid_request_error` ("prompt is too long") on every model, and on Claude 4.5 models and newer, output that reaches the limit stops with `stop_reason: "model_context_window_exceeded"`.